Priya, a cloud administrator at a university, gets a ticket: a lab's agent session will not start once an S3 folder is added to it. The lab uses the beta Create Session request for Claude Managed Agents on Amazon Bedrock, where `s3_mount` (folder) and `s3_object` (single file) resources have three prerequisites she can check.

First, S3 folders and files must be turned on for the account; otherwise create-session returns a 400 error, and the fix is to ask the AWS contact. Second, the agent must have the `read` tool enabled. Third, `environment_id`, the sandbox's ARN, must name an AgentCore Runtime on platform version V2, or an endpoint of one, with an image that supports S3 folders and files. When that third condition fails, either create-session returns a 400 error or every sandbox start fails, with `s3_mount_error` for mounts and `s3_copy_error` for objects.